**What does a good handoff message from coordinator to subagent look like in Claude Managed Agents?**

It stands on its own. In a multiagent session (beta), subagents see none of the coordinator's conversation; they share the container's filesystem, not each other's history. Each task therefore needs three things: the paths, the constraints and the report format. "Review the change we discussed" gives the subagent nothing to work with. A usable version reads: "Review `src/queue.py` and `src/retry.py` for concurrency bugs. A job must never run twice. Report each finding as file:line with a suggested fix, and say plainly if you found none." Ask for this style of briefing in the coordinator's `system` prompt, including both input and output paths.